**Q: Maybe the laptop session just hasn't finished provisioning? Thinking of adding a sleep-and-retry on `Local session not found.` from the Compliance API.**

Skip the sleep. Local sessions, which run on users' machines, have no provisioning (`pending`) state, so this 404 has no transient form.

The pattern you have in mind belongs to remote sessions, which run in the cloud. A remote session whose `status` is `pending` has no transcript yet, and its messages endpoint returns 404 until the session starts.

For a local ID, check `GET /v1/compliance/apps/sessions/local` instead, and remove the ID from your queue if it isn't listed. Don't confuse this error with `Local sessions are not available.`, a different 404 message that can be temporary.